The `fallback` content block is a boundary marker in a Claude API response that was requested with server-side refusal fallbacks, a beta feature in which another model takes over after one refuses. In the Rust SDK (the `anthropic` crate, in beta), its `kind()` method returns `"fallback"`. Thinking and tool calls positioned ahead of this block belong to the model that refused.

```rust
let message = client.beta().messages().create(params).await?;
for block in &message.content {
    if block.kind() == "fallback" {
        println!("Thinking and tool calls above came from the refusing model");
    }
}
```